Two wrong kinds of certificate authority (CA) meet two different outcomes on an MCP tunnel in Claude Enterprise. One uploads without an error, and then each request fails if it is the only CA on the tunnel; that one is the intermediate CA. The other gets an outright refusal from Anthropic, and that one is the publicly trusted root. Neither can stand in for the private, self-signed root that the tunnel's type requirement names.